An admin at an architecture practice changed a Claude Enterprise setting a few minutes ago and wonders whether the review page is showing an old snapshot. It is not, as long as the page has been loaded since the change. The Claude Enterprise security center, the Organization settings page that compares settings with Anthropic's recommended configuration, checks the organization's configuration each time the page loads. Controls that it checks automatically therefore reflect current settings, and loading the page again picks up the edit. A colleague who would rather pull the results into a script than open a browser has a route too: organizations with the Compliance API can read the same results through that API. The security center was announced in beta on November 5, 2026.